The `status` and `headers` properties on an `APIError` subclass thrown by the Anthropic TypeScript SDK hold the status and headers of the Claude API's response. If the request got no response, the two properties are `undefined`. Optional chaining keeps a header lookup safe in either case:

```typescript
try {
  await client.messages.create({
    max_tokens: 1024,
    messages: [{ role: "user", content: "Hello, Claude" }],
    model: "claude-opus-5-6"
  });
} catch (err) {
  if (err instanceof Anthropic.APIError) {
    console.log(err.status, err.headers?.get("retry-after"));
  }
}
```